A bioengineer designing a low-cost diagnostic for a neglected disease finds that neither "how much did we learn" nor "how many labs will use it" captures the point of his work. Page 1 of the Impact Assessment Document, which the Optimization Function Selection skill in Anthropic's bio-research plugin tells Claude to produce, has a place for this. It categorizes the project as Basic Science, Technology Development, Invention or Custom, with a rationale for why the category fits. It then names and defines an X-axis metric and a Y-axis metric, the two measures on which the project is judged. When a custom metric is used, the page adds a rationale for why standard metrics don't fit. One alternative metric the skill lists for neglected disease is quality-adjusted life years saved per $100 invested.